When messages land in spam or bounce rates run high, the Resend plugin in the Claude plugin marketplace has a skill aimed at those problems. The same skill applies when a developer builds email features, implements email capture, sets up SPF/DKIM/DMARC authentication, or works on compliance with CAN-SPAM, GDPR and CASL. That skill is called `email-best-practices`.